`option.WithResponseInto` lets Anthropic Go SDK code keep the typed result of a call and see the raw HTTP response too. After `client.Messages.New()` returns, `message.Content` holds the content, while `response.StatusCode` and `response.Header` hold the HTTP details. In the example, `ctx` is a context and `params` is an `anthropic.MessageNewParams` value.

```go
var response *http.Response
message, err := client.Messages.New(ctx, params, option.WithResponseInto(&response))
if err != nil {
	panic(err)
}
fmt.Printf("%+v\n", message.Content)
fmt.Printf("Status Code: %d\n", response.StatusCode)
fmt.Printf("Headers: %+#v\n", response.Header)
```